**`transformations.oversized_image` (Claude Messages API)**

The `oversized_image` key, inside an image block's `transformations` object, decides what the server does when the image exceeds the model's maximum image size. It accepts `"downsize"` or `"error"`, and `"downsize"` is the default. Under `"downsize"` the server scales the image down to fit. The dimensions the model observes then differ from those you sent, and you are not told about the change.

```json
{
  "type": "image",
  "source": {"type": "url", "url": "https://example.com/large-map.png"},
  "transformations": {"oversized_image": "downsize"}
}
```